**Testing an MCP login with AWS credentials**

Sofia's team uses Claude Platform on AWS, and her shell holds AWS keys and a session token. She wants to test a stored MCP login, but the command a colleague shared targets `api.anthropic.com` with a bearer token.

On Claude Platform on AWS, the beta `mcp_oauth_validate` call, which probes an MCP OAuth credential in a vault against its MCP server, goes to a regional host and is signed with SigV4:

```bash
curl https://aws-external-anthropic.$AWS_REGION.api.aws/v1/vaults/$VAULT_ID/credentials/$CREDENTIAL_ID/mcp_oauth_validate \
    -X POST \
    -H 'anthropic-version: 2026-10-21' \
    -H 'anthropic-beta: managed-agents-2026-04-01' \
    --aws-sigv4 "aws:amz:$AWS_REGION:aws-external-anthropic" \
    --user "$AWS_ACCESS_KEY_ID:$AWS_SECRET_ACCESS_KEY" \
    -H "x-amz-security-token: $AWS_SESSION_TOKEN" \
    -H "anthropic-workspace-id: $ANTHROPIC_AWS_WORKSPACE_ID"
```

The `--aws-sigv4` and `--user` options sign the request with her access key pair. The `x-amz-security-token` header carries the session token, and `anthropic-workspace-id` names the workspace. The region appears in both the hostname and the signing string.